Spend reports come out too low if they multiply a response's top-level token counts by a single price while the Claude API's beta advisor tool is in use. Those totals cover only the executor, the model writing the response. The advisor model it consults runs separately, is charged at its own rates, and is left out. Separate the two by walking `usage.iterations[]`, pricing `"advisor_message"` items at advisor rates and `"message"` items at executor rates. In this Python example, `usage` is the parsed JSON `usage` object:

```python
advisor_items = [i for i in usage["iterations"] if i["type"] == "advisor_message"]
executor_items = [i for i in usage["iterations"] if i["type"] == "message"]
```